Noor is finishing a Rust migration script. Her organization has a newly registered outside storage entry that she wants to switch on and an old one that she wants gone. She wrote one helper for both steps and assumed they would give back the same type.

They do not. In the Anthropic Rust SDK, both operations live on the beta resource `client.beta().organization().external_storage()`. `activate(ExternalStorageActivateParams)` calls `POST /v1/organizations/external_storage/{external_storage_id}/activate` and returns `BetaExternalStorage`. `delete(ExternalStorageDeleteParams)` calls `DELETE /v1/organizations/external_storage/{external_storage_id}` and returns a separate type, `BetaDeletedExternalStorage`.

```rust
// activate_params: ExternalStorageActivateParams
client.beta().organization().external_storage().activate(activate_params).await;

// delete_params: ExternalStorageDeleteParams
client.beta().organization().external_storage().delete(delete_params).await;
```

Noor splits her helper into two functions, one for each params struct and return type.